**Web search, content extraction and paper research through a Claude plugin**

Researching scientific papers or developer documentation, pulling the content out of a web page or a document, finding providers of structured data, and running a web search are all tasks that one Claude marketplace listing claims for a single plugin. That plugin is Firecrawl. Its description opens with these uses in the words "Firecrawl helps users search the web, extract page and document content, discover structured data providers, and research developer documentation and scientific papers."